**Where do the Anthropic client's log messages end up if I configure nothing?**

*Just started with `@anthropic-ai/sdk` in TypeScript. The rest of our app logs through consola. Is the Claude client stuck with whatever output it picks?*

Out of the box, the Anthropic TypeScript SDK writes to `globalThis.console`. You can change that by handing a logger object to the `logger` option when you construct the client, so consola can receive the messages. Most logging libraries are supported, among them pino, winston, bunyan, consola, signale and @std/log. Should yours not work, open an issue on the SDK's GitHub repository.

One kind of message bypasses the custom logger: warnings about a deprecated model or `thinking` setting go through `console.warn` regardless. Treat all SDK log output as debugging material, since its format and content may change between releases.